Sergei Yeo, a freelance backend developer, sets `CLAUDE_CODE_EXTRA_BODY` in his Claude Code environment. When Claude Code behaves oddly he wants to file a report, and before he does he asks what parts of his last API request would travel with it.

Claude Code 2.1.273 narrowed what those reports carry. It changed `/bug` and `/feedback` so that, from the last API request, they include only the model-behavior params: the model, the system prompt and the tools. Request metadata is omitted, and so are the `CLAUDE_CODE_EXTRA_BODY` fields. Sergei can file his report with either command:

```
/bug
```

```
/feedback
```

On 2.1.273 his extra body fields stay out of the report, while the model, system prompt and tools from that request are included.